**Claude Code on Amazon Bedrock and Google Cloud, Before and With the Claude Apps Gateway**

The Claude apps gateway is a self-hosted control plane for Claude Code that Anthropic introduced on June 29, 2026. It provides corporate SSO login, role-based access, centrally enforced policy, and per-user cost attribution. The "before" descriptions below are Anthropic's account of running Claude Code on Amazon Bedrock or Google Cloud prior to the gateway.

**Access**
- Before: the organization provisioned a cloud credential per developer.
- With the gateway: access follows the organization's Identity Provider (IdP), the system that the gateway authenticates developers against. Adding a developer to the IdP onboards them, and removing them offboards them.

**Settings**
- Before: settings were pushed manually to every laptop.
- With the gateway: administrators define managed settings once on the server. Clients receive that policy at sign-in, and the gateway enforces it on every request. Allowed models and default settings can be adjusted centrally.

**Spend**
- Before: seeing per-developer spend required standing up separate tooling.
- With the gateway: cost is attributed per user. Administrators can also set spend limits on a daily, weekly, or monthly basis and apply them to an organization, a group, or a user.